High Readiness is the top band in the scoring guide for the AI readiness matrix in Anthropic's Enterprise AI Transformation Guide for Retail. The matrix scores eight organizational dimensions from 1 to 6 each, and a total of 32-48 points places a retailer in this band. For such retailers, Anthropic's guide recommends launching a comprehensive transformation, with parallel pilots across customer experience, merchandising and operations.